Service issues are taken to AWS when an organization uses Claude via AWS AI Factories. Such an organization has contacts at both AWS and Anthropic, and the topic decides which one applies. Questions about the Anthropic agreement go to Anthropic's account team, whereas a problem with the service is raised with the organization's AWS account team or with AWS Support.